**Q: Some of my kids are pretty far behind in science, further than one tweaked worksheet can fix. Does the `k12-lesson-differentiation` skill have any way of pointing that out?**

It does. The science reference for Anthropic's `k12-lesson-differentiation` skill gives Claude a threshold: if the inferred gap for below-level students is wider than one within-band conceptual step, Claude should add a flag to the Next Steps block, one of the closing parts of the teacher's lesson plan.

The flag says that Tier 2/3 support may be needed beyond lesson-level differentiation. Its wording is "may be needed," so it raises a possibility for the teacher and does not declare that extra support is required. The flag is tied to that condition of a gap wider than one step.